**`request_body_id`, `message.id` and `message.uuid`**

These three attributes appear on Claude Code's OpenTelemetry event `claude_code.api_response_body` in v2.1.274 or later. The event itself is logged only when `OTEL_LOG_RAW_API_BODIES` is set.

- `request_body_id` repeats the value from the `api_request_body` event that the response answers.
- `message.id` is the ID the API assigned, found in the `id` field of the response body.
- `message.uuid` is the UUID of the response's final transcript entry.

Used together, `message.uuid` and `request_body_id` connect a transcript message to its request and response bodies.